# Troubleshooting merchant-mcp-server

These symptoms can appear when connecting a merchant agent hosted on Managed Agents to merchant-mcp-server, the reference MCP server in anthropics/commerce-agents.

**Requests through a development tunnel return 421.** The server's DNS-rebinding check produces that status when the `Host` header is not the loopback address. Use an HTTPS tunnel that ends on loopback and rewrites `Host` to `127.0.0.1:<port>`.

**Every apply is held.** Look for a notice printed when the server started. A `MerchantAgentConfig` passed to `build_server` is taken as given, and it needs `require_host_approval=False`. The built-in `default_config` has that value because, on this path, the approval step is the platform's `always_ask` prompt on `apply_change`, the tool that performs the live write.

**The config's guardrail limits differ from the backend's.** Apply re-checks the guardrail limits found in the `MerchantAgentConfig`. Keep those limits identical to the ones the backend uses when it stages a change.

**No presentation tools appear in the server's tool list.** This is expected. The presentation tools are custom tools in the agent manifest, and the portal executes them. Because the server offers none, `stage_shows_preview` is turned off.

**`load_skill` and `run_analysis` are missing.** Neither tool is served. Skills are loaded by the Managed Agents platform itself, which is why the server has no `load_skill`.